Finance wants two separate budget lines: credit bought for developers calling the API, and extra usage bought on top of the company's subscription. The analyst doing the split has been guessing from who made each purchase.

The Claude API's compliance activity feed states the kind directly. Each `platform_prepaid_credits_purchased` activity, which records prepaid credits purchased for the organization, has a `purchase_path` field:

- `api_credits` means API Console prepaid credits.
- `usage_credits` means extra usage credits on a subscription plan.
- `unspecified` is also a listed value, so the analyst's sorting should allow for it.

```
GET /v1/compliance/activities?activity_types[]=platform_prepaid_credits_purchased
```

Grouping the returned activities by `purchase_path` produces the two budget lines.